Work against the Resend email API runs in both directions: transactional emails go out, one at a time or as a batch, and inbound emails arrive via webhooks. It also takes in managing templates and domains and tracking delivery events. Within the Resend plugin on the Claude plugin marketplace, the skill for this API work is the one named simply `resend`.